**Q: I've got a nightly workflow that posts a comment saying "@claude please look at this" on an issue. The comment shows up fine, but Claude never responds. When I type the same thing by hand it works. What's going on?**

A: Your workflow is most likely posting that comment with its `GITHUB_TOKEN`, so the comment comes from the `github-actions` user. That user cannot trigger subsequent GitHub Actions workflows. GitHub does this as a security feature to prevent infinite loops, and it means the Claude Code GitHub Action (anthropics/claude-code-action) never starts.

To fix it, post the comment with a different credential. A Personal Access Token (PAT) works because it acts as a regular user, and a separate app token of your own works too. Use one of them in place of `GITHUB_TOKEN` when the workflow comments on the issue or PR.